A support engineer named Tomás wrote a Claude Code skill for triaging customer bug reports. Colleagues ask for it in many ways, so he crammed every phrasing into one long paragraph and left the skill's real purpose for the last sentence.

The `when_to_use` field in the `SKILL.md` frontmatter is the place for those phrasings. It gives Claude additional context about when to invoke the skill, such as trigger phrases or example requests, and Claude Code appends it to `description` in the skill listing. The two share a cap: their combined text is truncated at 1,536 characters in that listing to reduce context usage. Tomás should therefore put the key use case first, where it survives the cut.

```yaml
---
description: Triage a customer bug report and assign a severity
when_to_use: Requests like "sort this ticket" or "how bad is this bug"
---
```